Anthropic's retry period for failed writes limits how long a customer-owned bucket in Enterprise Frontier Safeguards (EFS, beta) can stay broken. A failed write is retried, and you should restore the bucket within about 46 hours of the request while leaving every workspace on it, or the data can be lost. Retrying ends by about 72 hours after the request, and Anthropic then deletes the data. It isn't sent to Anthropic-managed storage, and nobody can recover it.